`limit` is an optional numeric query parameter on the Claude API's beta Get Artifact Activity endpoint, `GET /v1/organizations/analytics/artifacts`. It sets the maximum rows to return, from 1 to 1000, with a default of 100. It acts as the page size only when `group_by[]` multiplies the cube of `artifact_type` and `is_shared` rows; the ungrouped cube is finite and is returned in full.

```bash
curl -G https://api.anthropic.com/v1/organizations/analytics/artifacts \
    -H "Authorization: Bearer $ANTHROPIC_API_KEY" \
    -d 'date=2026-09-01' \
    -d 'group_by[]=user_id' \
    -d 'limit=1000'
```